Anglers using a fishing report app see only a one-line promise to look something up and never the report itself. The app stores the first piece of the reply and ignores anything after it closes.

A streamed Messages API response that uses the web search tool can hold many content blocks, and each block event names its block through `index`. Anthropic's example on Claude Opus 5.6 runs from index 0 to 17 and begins like this:

| `index` | Block type | Content |
|---|---|---|
| 0 | `text` | "I'll check the current weather in New York City for you." |
| 1 | `server_tool_use` | the search call |
| 2 | `web_search_tool_result` | the results |
| 3 | `text` | the start of the answer |

A `content_block_stop` event ends one block, not the message. The app should keep content per `index` and continue reading until `message_stop`.